A repository's `.claude/settings.json` is its Claude Code project settings file, and it can enable a plugin for everyone who opens the repository. Enabling is a separate step from installing, and the file does only the first. If the plugin comes from an external source, such as a GitHub repository or an npm package, Claude Code does not download it until you install it yourself.